**Q: Newer model, higher price, I assume? Finance wants to know what moving from Fable 5 to 5.1 does to our bill.**

The base price did not rise. Claude Fable 5.1 and Claude Mythos 5.1 launched on September 1, 2026 at $10 / $50 USD per MTok (million tokens), the same as Claude Fable 5.

What changed was prompt caching. Cache reads on these two models were cut to $0.25 USD per MTok, which is 0.025x the base input price. Cache writes stayed unchanged. A workload that rereads cached prompts heavily benefits most: 4 million tokens read from cache cost $1.00 at that rate.

Tell finance not to copy the $0.25 figure to other rows. The price of a cache read differs by model, so no single number covers them all.